For Claude users who want up-to-date, cited web results drawn from an Amazon-operated index and delivered through their own AWS account, the Claude marketplace has a matching listing. Its summary line reads: "Current, cited web results for Claude from an Amazon-operated web index, served through your own AWS account." The plugin described that way is AWS Web Search, found at claude.com/marketplace/plugins/aws-web-search.